Each quarter, a finance controller at a publishing house asks IT which employees were moved between Claude seat levels. The IT administrator, Marek, has been keeping a hand-edited list that is always a few changes behind.

He can replace the list with the Compliance API's activity feed, which records a `claude_user_seat_tier_updated` activity when an organization member's seat tier is changed:

```
GET /v1/compliance/activities?activity_types[]=claude_user_seat_tier_updated
```

Two fields identify the affected member. `user_id` is the member's tagged ID, and `user_email` is their email address at the time of the change. If someone's address was different back then, the record shows the address as it stood when the seat changed, so Marek groups records by `user_id` and prints `user_email` for the controller to read. The `actor` field is separate from these two and describes who carried out the activity.